# Worked example: can an MCP server safely list tasks?

Consider a Model Context Protocol (MCP) server that has created tasks for several callers and receives a `tasks/list` request, a method from the experimental tasks feature of the `2025-11-25` specification. Which tasks should it return? SEP-2663, the Tasks Extension proposal created on 2026-04-27, works through the candidate scopes and concludes that the scoping cannot be defined.

**Scope by authorization context.** Every task should be bound to some authorization context so that a client cannot cancel a task, or retrieve its result, without the right to do so. Each server implements this under its own permission model. In many cases the binding is not possible. The task ID is then the only line of defense, and supporting `tasks/list` at all is unsafe.

**Scope by session.** Tasks could once be bound to a session. SEP-2567 (sessionless MCP via explicit state handles) removes sessions from the protocol, so this option is gone.

**Scope by handle.** A task ID can be an unguessable handle, and a server can recognize such handles one at a time. Without additional state, however, it cannot reliably tell that two unrelated handles belong to the same caller.

No other natural scope exists that a server can define unilaterally. SEP-2567 is one of five base protocol changes in the `2026-06-30` specification that shaped the redesign, along with implementation feedback. The others are SEP-2260 (server requests tied to a client request), SEP-2322 (Multi Round-Trip Requests), SEP-2243 (HTTP headers for Streamable HTTP), and SEP-2575 (stateless MCP). SEP-2663 is a historical record, and the current MCP specification and changelog are authoritative.